**Keeping the credential inventory out of git**

A list of credentials found in legacy code must not end up in a commit. The safeguard has two parts. First, `analysis/.gitignore` has to list both `SECRETS.local.md`, the credential inventory, and the pattern `*.local.patch`. Second, inside a git repository, no finding may be written until this check has been run (`$system` stands for the assessed system's name):

```
git check-ignore -q analysis/$system/SECRETS.local.md
```

Claude follows this sequence whenever credentials were discovered during the code-modernization plugin's modernize-assess command.